**Q: Is there a way to see how many tokens went into the 5 minute cache versus the 1 hour cache on a Claude Messages API call?**

Yes. The response's `usage.cache_creation` field breaks cached tokens down by TTL (time to live). It has two counts: `ephemeral_5m_input_tokens` is the number of input tokens used to create the 5 minute cache entry, and `ephemeral_1h_input_tokens` is the number used to create the 1 hour cache entry. Each defaults to 0.

```json
{"cache_creation": {"ephemeral_5m_input_tokens": 1200, "ephemeral_1h_input_tokens": 0}}
```

The `cache_creation` field is an object or null, so check for null before reading the two counts.